Block aimed to save 30% of employee time through AI in 2025, according to Anthropic's case study on its use of Claude in Databricks, but its stated goal went further: to shift from being constrained by delivery speed to being limited only by how fast it can innovate. Bradley Axen, Block's Principal Data and Machine Learning Engineer, argued, "The ceiling isn't saving 100% of your time. It's actually higher because you can have a whole team of agents working on your behalf, doing more than you could alone."